**Can an interrupt be aimed at just the advisor?**

*Experienced with the Messages API, newer to Claude Managed Agents (beta). A user sometimes says "don't bother asking for a second opinion" while a consultation is running. Will cancelling it error out the turn?*

It won't, provided that the interrupt is targeted. Each consultation runs in its own thread named `anthropic.advisor`. Send a `user.interrupt` event that carries that thread's `session_thread_id`, and only the consultation is abandoned. The agent receives a generic notice and goes on with its turn, which is also how a consultation that fails by itself is handled.

Don't omit the `session_thread_id`. A session-level `user.interrupt` halts every thread, the primary one included, and terminates the advisor thread with no advice delivered.